**One check for both advisor limits?**

*My monitoring code flags an `advisor_tool_result` whenever it contains an `error_code`. I assumed that covers every cap on the Claude API advisor tool. Am I missing cases?*

Yes, you are missing the token cap. The advisor tool (beta) reports its two optional limits in different places. When a request exceeds `max_uses`, the cap on advisor consultations per request, the `content` of the `advisor_tool_result` block is an error object:

```json
{"type": "advisor_tool_result_error", "error_code": "max_uses_exceeded"}
```

When the advisor reaches `max_tokens`, the per-call bound on its thinking plus text, the signal is `stop_reason: "max_tokens"` on the result block, and a truncation note is appended to the advice that the executor model sees. Your monitor needs two checks: one on the type and `error_code` of `content`, and one on the block's `stop_reason`.